An intern at a museum is wiring up a visitor question kiosk. Her first draft has the server send nothing except the visitor's question to Claude on Google Cloud's Vertex AI, and she wonders what else belongs in the call. Every request to Claude on Vertex AI must include four things:

- Google Cloud credentials, which authorize the request on Google Cloud.
- Model, the name of the specific model to use.
- Messages, a list that contains the user's input text.
- Max tokens, a limit on how many tokens the model can generate, where tokens are small chunks of text such as words, parts of words, spaces, or symbols.

She adds the missing items on the museum's own server. The kiosk screen never holds the credentials, since anything in client code is visible to anyone.